When a clearance grant request is taken off a workspace, the Claude Compliance API logs the removal in its activity feed. Someone reviewing the feed can tell which workspace was affected from the tagged ID in `workspace_id`, and which type of clearance grant was involved from `grant_type`. The entry to search for at `GET /v1/compliance/activities` has the type `platform_clearance_workspace_grant_request_cleared`. Creating or updating a grant request is logged under a different type, `platform_clearance_workspace_grant_request_set`.